**Skills in Claude Code**

Skills are extra capabilities in Claude's toolkit in Claude Code. A skill can be reference material, like an API style guide, or an invocable workflow that you trigger by typing `/<name>`, like `/deploy`. Claude Code includes bundled skills, among them `/code-review`, `/batch`, and `/debug`. You can also create skills of your own alongside the bundled ones.